**`client.Beta.Sessions.Events.Send` for custom tool results in Go**

`Events.Send` delivers events to a Claude Managed Agents session through the Anthropic Go SDK's beta namespace. One event it carries is a custom tool result, set as `OfUserCustomToolResult` inside the `Events` slice. Look at the call's `evaluated_permission` beforehand: an `ask` needs confirmation before the tool runs, and a `deny` gets neither a run nor a result.

```go
_, err = client.Beta.Sessions.Events.Send(ctx, session.ID, anthropic.BetaSessionEventSendParams{
    Events: []anthropic.BetaManagedAgentsEventParamsUnion{{
        OfUserCustomToolResult: &anthropic.BetaManagedAgentsUserCustomToolResultEventParams{
            CustomToolUseID: "sevt_abc123",
            Content: []anthropic.BetaManagedAgentsUserCustomToolResultEventParamsContentUnion{{
                OfText: &anthropic.BetaManagedAgentsTextBlockParam{Text: "All 42 tests passed."},
            }},
        },
    }},
})
if err != nil {
    panic(err)
}
```